# Code review: override rows for a Claude apps gateway

A teammate proposes this change to `gateway.yaml`, intending to have the Claude apps gateway's spend meter charge contracted Sonnet 4.6 rates on Amazon Bedrock:

```yaml
pricing:
  overrides:
    - upstream: bedrock
      model: claude-sonnet-4-6
      input: 3.30
      output: 16.50
      cache_read: 0.33
      cache_write: 4.125
    - upstream: bedrock
      model: us.anthropic.claude-sonnet-4-6
      input: 3.30
      output: 16.50
      cache_read: 0.33
      cache_write: 4.125
```

**Blocking: this fails boot.** Both rows target `bedrock`, and the two `model` values are spellings of one built-in model. The gateway refuses two rows for one upstream that name the same model.

**The second row is redundant anyway.** The built-in ID `claude-sonnet-4-6` already spans every dated, regional Amazon Bedrock, or Google Cloud's Agent Platform form that the meter prices as Sonnet 4.6. Only other strings, such as an alias or an inference-profile ARN, are matched literally (case-insensitively) against the client's ID or the string sent upstream.

**If the goal was regional pricing,** restructure it. A row prices one model on one upstream, identified by its `upstreams[].name`. Define a named upstream per region and give each its own row.

**If an ARN or alias row is added later,** more than one row may match a request. The most specific wins: first the row equal to the exact string sent upstream, next the row matching the exact ID the client sent, and last the row naming the built-in model.

**Units look right.** Rates are USD per million tokens, and each must exceed 0 without going over 10000. A full row has the keys `upstream`, `model`, `input`, `output`, `cache_read`, `cache_write_5m` and `cache_write_1h`; the legacy `cache_write` used here fills the two cache write rates.